Priya runs support for a small project-management tool and reads every incoming message herself to decide who should answer it. Questions like "how do I get my data into Excel?" slow her down the most.

The routing pattern in the Claude Cookbook notebook "Basic workflows" (published December 19, 2024) fits her problem. Routing means that one LLM call picks a specialized path based on the input. In the notebook's Python example, the paths were four support teams: billing, technical, account and product. The third test ticket came from Mike, who asked how to bulk export all his project data to Excel, and the recorded run sent it to "technical".

Priya can define a dictionary that maps team names to prompts, then call the notebook's `route()` function:

```python
response = route(ticket, support_routes)
```

The notebook's code is a sample implementation, not production code.